A municipal permitting app should review stacks of building applications through a background program of parallel agents. Its developer doesn't want the agent handing out individual tasks to helpers on its own.

The fit is dynamic workflows in Claude Managed Agents (beta): the agent writes a program that runs many agents and combines their results. Set `multiagent.type` to `"multiagent_20261001"` and enable `workflows`. This type also turns on `subagents`, meaning direct delegation, by default. Getting workflows alone therefore takes an explicit disable. With the Python SDK:

```python
agent = client.beta.agents.create(
    name="Permit Reviewer",
    model="claude-opus-5-6",
    system="You review permit applications. For more than a few, start a workflow run that reads them in parallel and combines the findings.",
    tools=[{"type": "agent_toolset_20260401"}],
    multiagent={
        "type": "multiagent_20261001",
        "workflows": {"type": "enabled"},
        "subagents": {"type": "disabled"},
    },
)
```

Dropping the `subagents` line leaves both enabled. On Amazon Bedrock the `multiagent` block takes only the `coordinator` type, so this configuration isn't available there.